The `config` object in the minimal Zoom Video SDK UI Toolkit example, as shown by the Zoom plugin's `ui-toolkit/web` skill, has four top-level keys: `videoSDKJWT`, `sessionName`, `userName` and `featuresOptions`. The last of these is a nested object that switches features on, here video and audio.

```javascript
const config = {
  videoSDKJWT: "YOUR_JWT",
  sessionName: "test-session",
  userName: "User",
  featuresOptions: {
    video: { enable: true },
    audio: { enable: true }
  }
};
```

The strings "YOUR_JWT", "test-session" and "User" are placeholders to be replaced with real values.